**Project knowledge and project instructions in classic Claude projects**

Project knowledge is the knowledge base of a classic Claude project (the version that predates the new beta). Users upload documents, text, code, or other files to it, and Claude uses that material to understand the context and background of individual chats within the project. Project instructions, defined per project, further tailor how Claude responds. They can, for example, tell Claude to adopt a more formal tone or to answer from the perspective of a specific role or industry.